A developer-tools lead has rolled out a set of add-ons for Claude Code across her company, and several engineers have installed extras on their own machines. Before anyone moves from the command line to the graphical app, she needs to know whether those add-ons will behave the same. With the redesign released on April 14, 2026, the Claude Code desktop app has parity with CLI plugins, meaning the plugins used with Claude Code's command-line interface.

Both kinds she is worried about are covered. Claude Code plugins that an organization manages centrally work in the desktop app, and so do plugins a user installed locally. According to Anthropic, they work in the desktop app exactly the way they do in the terminal.